`openssl s_client` performs the HTTPS server check for the Claude Desktop older-servers change, which has steps for Claude for Government and Claude Desktop on third-party (3P). Run it from the users' network in a Bash terminal with OpenSSL 3 or later, substituting the server's own name and port:

```bash
openssl s_client -connect git.example.com:443 \
  -cipher ECDHE+AESGCM -groups P-256:P-384:P-521 \
  </dev/null 2>&1 | grep -E 'Cipher is|sigalg'
```

If users reach the server through a proxy, add the proxy after `s_client`, as in `-proxy proxy.example.com:8080`. Run the command again after each change to the server.